While reviewing a junior colleague's pull request, a team lead at a logistics firm finds the checks in their Zoom notification handler jumbled together and wonders which should come first. The meeting-events webhook example in the partner-built Zoom plugin (anthropics/knowledge-work-plugins) uses a fixed order of three steps. It first answers the URL validation challenge, the `endpoint.url_validation` event required for new subscriptions, and returns immediately. Next it verifies the webhook signature and rejects a mismatch. Only after both does it dispatch the meeting event to a handler, so no handler runs on an unverified request. The helpers `handleUrlValidation` and `verifyWebhookSignature` perform the first two steps:

```javascript
if (req.body.event === 'endpoint.url_validation') {
  return handleUrlValidation(req, res, WEBHOOK_SECRET);
}

if (!verifyWebhookSignature(req, WEBHOOK_SECRET)) {
  console.error('Invalid webhook signature');
  return res.status(401).send('Invalid signature');
}

const { event, payload } = req.body;
```